An escape room chain is giving each venue its own hint-giving agent. The contractor plans one Amazon Bedrock project per venue, plus AWS access roles, and searches the Anthropic Terraform provider for a way to generate them alongside the agents.

That search comes up empty. For Claude Managed Agents on Amazon Bedrock, the provider creates neither IAM roles (AWS identities that carry permissions) nor Amazon Bedrock projects. Both have to be set up by other means, and the provider block then refers to a project through `workspace_id`:

```hcl
provider "anthropic" {
  platform       = "bedrock"
  aws_region     = "us-east-1"
  aws_account_id = "123456789012"
  workspace_id   = "proj_01AbCdEf23GhIj"
}
```

Writing a new ID there doesn't bring a project into being, and the provider doesn't check that it exists. With a missing project, a run that reads or deletes a resource stops with `Cannot tell whether the resource exists`.